**Why a workspace header changes nothing**

A language-learning startup keeps staging and production apart with two Claude Platform workspaces. Hoping for the same split when managing Claude in Slack, a developer sends `anthropic-workspace-id` with the staging value and sees identical results either way.

The Claude Tag API, in beta for Claude Enterprise organizations only, ignores the `anthropic-workspace-id` header. Nothing in Claude Tag belongs to a Claude Platform workspace, so the header has nothing to select.

Claude Tag is a claude.ai product. It is unrelated to the Claude Console and to Claude Platform organizations, workspaces and API usage. What a request acts on is the Claude Enterprise organization that its Enterprise Admin API key belongs to. The developer should drop the header and treat these "staging" calls as real changes to that organization's Claude Tag setup.